**`invalid_target` in MCP authorization**

`invalid_target` is an error an authorization server might return when it rejects the `resource` value for a Model Context Protocol (MCP) server. Clients send `resource`, the MCP server's URL, while requesting authorization and tokens. The fix is to register the server's URL at the authorization server exactly as clients send it, with the path and any trailing slash included. The rejection won't always carry this error name, so apply the same fix whenever `resource` is refused.